Deals at a logistics firm stall after the handshake, because a contracts specialist needs days to turn agreed terms into paperwork that both sides can sign. He looks for an example of a lawyer speeding this up without giving up oversight. Anthropic described one at Gusto, among its examples of customers working with Claude. According to Anthropic, one member of Gusto's commercial legal team built a tool in a few hours that turns negotiated terms into signature-ready contracts. Turnaround went from over a week to hours. The detail that matters for the specialist's concern is that human review stayed in place: the person who built the tool still reviews anything negotiated.